**The Issuer check**

The Issuer check opens the validation of an identity assertion (a signed JWT) in Enterprise Managed Auth for Claude connectors, on Team and Enterprise plans. The connector's authorization server confirms that `iss` is an exact string match for an issuer the customer's workspace trusts, and it does so before fetching any keys. The comparison covers the entire URL, path included. Claude issuer URLs, in the form `https://identity.anthropic.com/issuers/<issuer-id>`, differ only in their path, so matching on a prefix or the host lets other customers' users in.